A solo developer contracted by a concert venue has read about testing shopping assistants and wants working examples, plus help writing the tests, before building anything of her own.

Anthropic published a reference repository, `anthropics/commerce-agents`, alongside its September 2, 2026 guide to the anatomy of effective commerce agents. The repository contains both a consumer agent, which shops with customers, and a merchant agent, which serves the business side. It has runnable examples for retail, travel, telecom, and entertainment, so her line of work is among them.

For the tests, the repository includes a Claude Code plugin with an eval-authoring skill, built with the eval approach that the guide's authors recommend. An eval here is a test of agent behavior run before deployment. Anthropic describes the repository as a blueprint with the harnesses, patterns, and guardrails an engineering team needs to get a commerce agent running in days.